Text whose Claude token count is wanted travels to the Claude API as a message, inside a list. A single entry with the role `user` and the text as its content does the job:

```python
messages = [{"role": "user", "content": "Draft a release announcement."}]
```

That Python list is passed as `messages`, alongside `model`, the ID of the Claude model that will run inference, because each count is specific to a model. The call that takes both is `count_tokens`, and the number it returns sits in the response field `input_tokens`.